An application on a second machine cannot send API requests to a self-hosted Claude Managed Agents server that still uses its default address. That default is `127.0.0.1:8400`, so access is limited to the machine running the server. The setting that controls both address and port is `server.addr`. All API traffic is accepted at that one address and port; the Prometheus metrics endpoint and the listener for the egress gateway are separate, and each stays closed until you enable it.